**Three research tools from one course**

Re-explaining a project to Claude, keeping up with the literature and judging a new model each have a matching tool that a scientist can build. A workspace holding the research context ends the repeated explanations. A weekly-reporting agent finds fresh papers in the field. A five-task benchmark reveals whether a new model does the scientist's own work better. Learners construct all three in AI Fluency for Scientists, a beta Claude Academy course.